**Q: I run a small sales team and spend a lot of time prepping for prospect calls. Did Anthropic say anything about how sellers might use Claude's web search?**

Sales teams were one of four groups Anthropic named among popular ways to use Claude with web search in its March 20, 2025 announcement. The suggested approach was analyzing industry trends to learn prospects' key initiatives and pain points. Anthropic said this could transform account planning and drive higher win rates through informed conversations with prospects. That outcome is Anthropic's own description of the use case. The other three groups listed were financial analysts, researchers and shoppers.